# Downloading one version of a Code Artifact with the Compliance API

In Anthropic's Compliance API, Download Code Artifact Version Content returns one version of an Artifact. The request is `GET /v1/compliance/apps/code/artifacts/{artifact_id}/versions/{version_id}`, where `artifact_id` is a tagged ID such as `cart_abc123` and `version_id` is an opaque identifier from the Artifact's `versions` list.

```bash
curl https://api.anthropic.com/v1/compliance/apps/code/artifacts/$ARTIFACT_ID/versions/$VERSION_ID \
    -H 'anthropic-version: 2026-10-21' \
    -H "Authorization: Bearer $ANTHROPIC_COMPLIANCE_API_KEY"
```

The content is the response body itself. It streams in chunks, with no `Content-Length`.

A version with more than one file comes back as a ZIP archive when the request adds `multi_file_format=zip`. Claude Docs and Claude Sheets, the Artifacts whose `artifact_type` is `claude_docs` or `claude_sheets`, are the exception: their versions never arrive as a ZIP.

These headers describe the response:

- `Content-Type` is `application/zip` for an archive and the stored MIME type for anything else.
- `Content-Disposition` has the RFC 5987 form `attachment; filename*=utf-8''<name>`. An archive is named `{artifact_id}-{version_id}.zip`. Everything else is named `{artifact_id}-{version_id}.txt`, regardless of what the content is.
- `Cache-Control` is `no-store, private`.
- `Content-MD5`, in base64, is sent only for a single file stored uncompressed, so a ZIP archive never carries it. Check the body against it whenever it is present.

The download covers the version's files only. Some Artifacts keep other content, such as data saved while people use them and files uploaded separately from a version. That content is not in the response, and the archive's index, `files.json`, does not mention it in its `files` list or its `omitted_files` list.